A scheduled task in the Claude tab of Claude Desktop on third-party (3P) can finish with a search or fetch step missing. This happens when the task runs on its schedule in **Auto** and calls a web tool that the user, and not the organization's configuration, has restricted to asking first. Claude Desktop turns down that call and lets the rest of the run proceed. The setting to check is **Always ask** on the user's **Web search** or **Web fetch** row.